**I've got Claude Code from Homebrew on my Mac and from WinGet on my Windows desktop, plus the native install on both. What are the uninstall commands for the package manager copies?**

On macOS, remove the Homebrew install of Claude Code with:

```bash
brew uninstall --cask claude-code
```

If you installed the `claude-code@latest` cask, substitute that name:

```bash
brew uninstall --cask claude-code@latest
```

On Windows, the WinGet install is removed with:

```powershell
winget uninstall Anthropic.ClaudeCode
```

That leaves the recommended native install on each machine, at `~/.local/bin/claude` on the Mac and `%USERPROFILE%\.local\bin\claude.exe` on Windows. Keeping a single installation matters because multiple Claude Code installs can cause version mismatches or unexpected behavior.